A machinist pulls a part off the fixture, sees a bolt sitting loose in a drilled hole, and scrawls "hole too big" on a tag. The inspector who picks it up asks what should go in the formal record. The NCR contract in Anthropic's claude-for-manufacturing plugin uses those very words as its example of what to avoid. A nonconformance report (NCR), the record that something failed its requirement, begins with what was found, and the contract asks for the observed condition measured where possible: "Hole diameter 0.512 in," not "hole too big." So the inspector measures the hole and records the reading. The observed condition goes in the required `condition_found` field, and readings go in the `measurements` list, where each entry holds characteristic, measured, nominal, tolerance, uom, gage and source_ref.